When an agent moves from `/repo` to a worktree, Claude needs to know, yet rewriting the `system` prompt or the opening message would invalidate later reasoning on Claude API models with preserved thinking (Claude Fable 5.2, for example), whose thinking signatures record everything sent earlier. Facts that vary by session or request share this problem: the clock, the account line, the environment, developer-controlled instruction files, feature flags, model and client version. State them one time in the first user turn, or in a `role: "system"` message placed after it, then append deltas such as "Primary working directory: /repo/worktrees/x (was /repo)".